A research software engineer opens a run folder mid-morning and wants to tell, from file names alone, whether the work finished or another batch of questions went out. In `/math-proof:siege`, from the math-proof plugin, each round's plan step ends in one of two ways. If and only if the material in hand fully establishes the goal, the judge sub-agent writes a file with one line naming where the material establishes it, and writes no queries:

```
DIR/round{r}_DONE.md
```

Otherwise it writes between 1 and that round's cap of query files, numbered consecutively:

```
DIR/round{r}_q1.md
DIR/round{r}_q2.md
```

Here DIR is the run directory and r the round number. The DONE file is never written in the same step as a raise of the goal to a stronger statement; a raising step composes a wave of queries for the new goal instead.